Five to ten lines of meaningful code is the size of contribution that Claude is told to look for from the user under Anthropic's learning-output-style plugin. Those openings are meant to fall in business logic and design choices, where the user's input matters. Around each one, Claude is instructed to set up the context and location, lay out the trade-offs, guide the user's implementation, and give educational insights both before and after code is written. This replaces automatic implementation of everything.